**Reviewing and deleting organization invites in the Claude API**

An administrator who wants to withdraw a pending invitation to join an organization can delete it through the Claude API's beta Organization endpoints. To see which invites the organization has, send `GET /v1/organizations/invites`, known as List Invites. To look at one of them by ID, send `GET /v1/organizations/invites/{invite_id}`, known as Get Invite. Removing a pending one takes `DELETE /v1/organizations/invites/{invite_id}`, which shares its path with the retrieval call and is named Delete Invite.